Diego's Claude Code dashboard shows build status, and it runs several slow lookups each time it draws. He assumed waiting was free because lookups do not count toward a hook's own running time, yet the panel sometimes fails to show up.

His dashboard is a mod, a plugin with event hooks, and two hook types have a separate limit on waiting. A `ui.render` hook, which returns the tree of elements to draw, may wait on mods API calls for up to 30 seconds per event. A `plugin.register` hook may wait up to 10 seconds, not counting `$.ui.ask`. Claude Code skips a hook that exceeds a time limit.

The `ui.render` limit and the `$.ui.ask` exemption both require Claude Code v2.1.326 or later. Diego should keep the calls his render hook waits on under 30 seconds for each event.